**Q: My understanding is that the Zoom bot authenticates the Meeting SDK with its OBF token, the same one it uses to join. Is that right?**

No. In the Linux Meeting SDK bot example from the Zoom plugin (partner-built, in anthropics/knowledge-work-plugins), the SDK is authenticated with a JWT generated from the SDK key and secret. The OBF token, which lets the bot join "on behalf of" a user, is fetched afterwards from the REST API and used for joining.

The example sets `jwt_token` on an `AuthContext` and passes that context to `SDKAuth` on the service that `CreateAuthService()` returns:

```cpp
AuthContext authCtx;
authCtx.jwt_token = generateJWT(SDK_KEY, SDK_SECRET);

IAuthService* authService = CreateAuthService();
authService->SDKAuth(authCtx);

// Wait for auth callback...
```

After calling `SDKAuth`, the bot waits for the auth callback before it moves on to fetching meeting details.